Two administrators at a university library, Helen and Ravi, each added a different add-on to the same Claude Tag setup within minutes of each other. Both had started from the same earlier list. Afterwards only Ravi's addition was there.

They were both calling Update Bundle Plugins (`POST /v1/organizations/claude_tag/bundles/{bundle_id}/plugins`), the beta Claude API endpoint that replaces the list of Plugins a Claude Tag Bundle holds. When two updates are made to the same Bundle, the later one wins. Each request's `plugin_ids` replaces the entire list, so Ravi's request, arriving second and lacking Helen's Plugin, became the Bundle's contents.

To end up with both, one of them sends a single `plugin_ids` array containing the entries the Bundle now holds plus Helen's Plugin, and they agree on who sends updates so that a later request does not undo an earlier one.